**Reading the `content_expires_at` timestamp**

`content_expires_at` tells you when a flagged message expires in the Safety Cases API, a beta part of the Compliance API. It falls no more than 28 days after the `created_at` of the message itself. For example:

```json
"created_at": "2026-11-23T17:58:12.482913Z",
"content_expires_at": "2026-12-21T17:58:12.482913Z"
```

The message can stop being readable before that timestamp, and an open Safety Case doesn't push it back. Read and save each message when its Safety Case arrives.